Suppose a Claude API request asks for JSON with a string property named `summary` and also tells Claude to halt at the text `END`. If `END` turns up within the `summary` string, the schema allows it there, and the JSON ends early. If it turns up somewhere the schema has no room for it, it's treated as non-matching output instead. This is the rule for a stop sequence used with structured outputs: the early ending happens only at places where the schema accepts the text.